An IT administrator at an architecture practice is checking what software Claude relies on to create, read and inspect Word files. The docx skill in Anthropic's anthropics/skills GitHub repository lists four dependencies: the `docx` npm package, `pandoc`, LibreOffice (`soffice`) and `pdftoppm` (Poppler).

Each has its job in the skill. New documents are written with a `docx` script, and `pandoc -t markdown file.docx` reads content. LibreOffice converts the output to PDF, and `pdftoppm` turns the PDF pages into images that Claude can look at:

```bash
python scripts/office/soffice.py --headless --convert-to pdf output.docx
pdftoppm -jpeg -r 100 output.pdf page
```

The npm package carries a condition. The skill describes `docx` as preinstalled, so Claude is told to call `require('docx')` directly and to run `npm install docx` only if that require fails.